Rotation of a Claude Tag Bundle credential has a short changeover period. After an update through the Claude Tag API (beta, Claude Enterprise organizations only), Claude Tag begins using the new secret within about a minute, and tasks already underway switch to it too. A Bundle credential is what lets Claude call an outside service from Slack. Leave the old secret valid at that service for a few minutes after the update, and revoke it only once that time has passed.